**`appendOfflineAccess` in `inferenceGatewayOidc`**

`appendOfflineAccess` is a boolean attribute, `true` by default, of the Claude Desktop on 3P `inferenceGatewayOidc` object (deprecated, still working). In access-token mode it adds `offline_access` to the scopes so that the identity provider returns a refresh token for silent refresh. Turn it off only when your authorization server rejects `offline_access` as an unknown scope, and in that case add the server's own refresh-token scope to `scopes`.

```json
"bearerTokenType": "access_token",
"appendOfflineAccess": false,
"scopes": "<api-scope> <refresh-token-scope>"
```